**Q: Shouldn't a latency study of a Claude API workload end with a single winner, the fastest setup found?**

It ends with two. The measured latency search for a Claude API workload picks the best setup at no more than today's cost, and also the best setup within the cost limit per task that was agreed in the plan.

Neither is reported with the timings gathered while searching. Both results are re-run in a fresh pass, meaning a new run over the same tasks, interleaved, with the current setup included as the baseline. The numbers from that fresh pass are the ones reported, and the person who owns the workload decides from them.